`group_by[]` decides which dimension fields are filled in the rows of `GET /v1/organizations/analytics/usage_report`, the legacy Claude API usage report for Claude Enterprise organizations (key scope `read:analytics`). The nine fields are `claude_tag_category`, `claude_tag_user_id`, `context_window`, `inference_geo`, `model`, `product`, `rbac_group_id`, `slack_channel_id` and `speed`, whose values are `fast` or `standard`. Each is populated only when it is listed in `group_by[]` and is null otherwise. This request fills `product` and `speed`:

```bash
curl -G https://api.anthropic.com/v1/organizations/analytics/usage_report \
    -H 'anthropic-version: 2026-10-21' \
    -H "Authorization: Bearer $ANTHROPIC_API_KEY" \
    -d 'starting_at=2026-09-01T00:00:00Z' \
    -d 'group_by[]=product' \
    -d 'group_by[]=speed'
```